Location scouts for a film crew see just two labels on their agent's long search jobs, "busy" and "not busy", and cannot tell a paused search from a finished one. The app is written in C#.

For an agent with dynamic workflows turned on, Claude Managed Agents (beta) puts three status events for each workflow run on the session's stream, all carrying `workflow_run_id` (`WorkflowRunID` in C#):

- `workflow_run.status_running`: the run is running.
- `workflow_run.status_idle`: the run was paused, for example at the session's budget.
- `workflow_run.status_ended`: the run is over, and `result` has a `type` stating how it ended (`Result` and `Type` in C# and Go).

Three labels map onto these events, with one caution. After an interrupt, a pause might send no idle event and a resume might send no running event, so the displayed label can be out of date.